An LLM gateway used by Claude Desktop on third-party (3P) should send its full certificate chain, including the intermediate certificate that issued the gateway's own certificate. When that intermediate is absent, the change is made on the gateway or on the load balancer in front of it. To check what is actually sent, use a machine with a direct connection to the gateway, substitute the real host name for `llm-gateway.example.corp`, and run this `openssl` command:

```bash
openssl s_client -connect llm-gateway.example.corp:443 -servername llm-gateway.example.corp -showcerts </dev/null
```